Measuring the path from an escaped defect to a request for quotation (RFQ) takes three moments in time in Anthropic's claude-for-manufacturing plugin. Detection comes first, stamped by `ncr-writeup` as `escape_detected_at`, brought over from `ncr.md` and mandatory when `escape_occurred` applies. The raising of the supplier-caused flag comes second, always stamped by `root-cause-capa` as `determination_made_at`. Issuing the RFQ ends the window, and `supplier-quote-request` logs it as `rfq_issued_at`. These three stamps, rather than two, are the instrumentation of Chain 5.